Saved SSH, cloud and similar logins became hidden from sandboxed commands by default in Claude Code 2.1.341. Claude Desktop had that hiding paused, with two exceptions: telemetry off, and third-party providers where Claude Code's own settings turn the sandbox on. Admins of Desktop were warned that any setting placed in managed settings switches the sandbox off unless `parentSettingsBehavior: "merge"` is used. One login can be opened up with `sandbox.filesystem.allowRead`. All of them can be opened, and Desktop admins can keep access through managed settings, by giving `sandbox.credentials.preset` the value `"none"`.